Because an option name is fixed once it is released, review of that name has to happen before the hand-written helper carrying it ships. Duplicate options or functions are ruled out, leaving one way to accomplish each task. A pair of settings able to contradict one another is a signal to search for one setting with additional values, so the conflict can't arise. Contributors to `anthropic-sdk-typescript` will find these option rules in the repository's `CLAUDE.md`.